Amateur astronomers plan observing nights with an app that runs on Claude Mythos 5.1 with thinking enabled. The developer wrote a workaround that bundles the user's follow-up remarks until the end of a tool loop, fearing that each typed remark would force the earlier conversation to be reprocessed at full price.

The workaround can go. Thinking blocks are the reasoning Claude produces before it answers, and Claude Mythos 5.1 preserves the ones from previous turns by default. On the Claude API, a regular user message (one that carries no tool result) therefore leaves the messages portion of the prompt cache valid. Claude Mythos 5, Claude Mythos 5.2, Mythos Preview, Claude Fable 5, Claude Fable 5.1 and Claude Fable 5.2 behave the same way.

This holds while thinking stays enabled. Turning thinking on or off between requests still invalidates the messages cache on every model.